**`JSON.stringify` for agent IDs (TypeScript Claude Agent SDK)**

`JSON.stringify(message.message.content)` turns a message's content into one string, which makes a subagent's ID searchable without traversing nested block types. Apply it to messages whose `type` is `"assistant"` or `"user"`, then match `/agentId:\s*([\w-]+)/` and take the first capture group. The ID comes from the Agent tool result and is needed to resume the subagent.

```typescript
import { type SDKMessage } from "@anthropic-ai/claude-agent-sdk";

function extractAgentId(message: SDKMessage): string | undefined {
  if (message.type !== "assistant" && message.type !== "user") return undefined;
  const content = JSON.stringify(message.message.content);
  const match = content.match(/agentId:\s*([\w-]+)/);
  return match?.[1];
}
```